# True or false: Claude Developer API keys

Decide on each statement before reading the answer.

**1. A Developer API key is a public identifier for your project.**
False. It is a secret, and it gives your code the ability to call Claude through the Claude API. It comes from the Claude Console and belongs in the `ANTHROPIC_API_KEY` environment variable.

**2. Authenticating to Claude is impossible without an API key.**
False. There are authentication methods that don't use a key, so you might not need one.

**3. A greyed-out Create key button on the Console's API keys page always points to your role.**
False. Your role is one candidate, since it might not permit key creation. The other candidate is an organization-level decision: an organization admin might have turned off key creation. The same two explanations apply when the **Create key** button is absent altogether.

**4. This command makes the key available in the shell where you run it:**

```bash
export ANTHROPIC_API_KEY="sk-ant-..."
```

True, once `sk-ant-...` is replaced with your full key. The command sets the environment variable for the current shell session.

**5. After running that command once, every terminal you open later has the key.**
False. The setting lasts for the one session. Configuring the variable for every new shell is a separate procedure, as is setting it on Windows.

**6. The variable name is a free choice as long as it holds the key.**
False if you want automatic pickup. The name that the SDK and the CLI read automatically is `ANTHROPIC_API_KEY`.